Checking the status of your MCP servers while away from the terminal is done from the phone: in the Claude mobile app, connected to a local Claude Code session through Remote Control, `/mcp` replies with a status summary in text where the terminal would show a picker. A browser gives another result, because `/mcp` with nothing after it brings up the claude.ai connectors directory on the web.